**Building EFS storage with in-house scripts. The template has `${…}` bits and a partition value. What goes there, and how closely must I follow it?**

Substitute your own values for each `${…}` placeholder, and use `aws` as the partition. Follow it closely: copy every setting, since **Test setup** compares parts of your setup with the template.

For customer-owned storage on Amazon S3 in Enterprise Frontier Safeguards (EFS, in beta), the CloudFormation template is the reference even when you don't deploy with CloudFormation. In the Claude Console's **Connect storage** dialog, go to **Create in AWS** and select **CloudFormation** to download it. Next, select **Your own tooling** and write down the external ID and the role ARNs shown there.